**Q: Package metadata usually has a license field. Is it true that the ip-legal oss-review skill still insists on the license itself before reporting something like copyleft?**

That's correct. The quality checklist in the oss-review skill, from Anthropic's claude-for-legal GitHub repository, requires that the actual license text, not just metadata, was read for any copyleft or non-OSI finding. Copyleft here covers the skill's weak and strong copyleft classes. Non-OSI refers to source-available licenses such as SSPL, BUSL, Commons Clause and Elastic License, which the skill says are not open source. The skill's instructions give a reason for reading the text: LICENSE files can be wrong and package metadata can be stale. They also warn against relying on GitHub's "open source" badge.